**An entry-level option that moves to the members**

One cleanup step in upgrading Claude's computer use tool is removing options that toolset entries don't support. One of those options is relocated instead of deleted. On `computer_toolset_20260801` it goes under `configs` and is repeated for each member tool that is enabled (members are the individual actions, such as `screenshot` and `left_click`). The value cannot differ between enabled members. The option handled this way is `defer_loading`.